**Q: How common are Bash allow-rules among Claude Code CLI users, and how broad do they tend to be?**

According to Anthropic, as of June 2026, 49.5% of active Claude Code CLI users had manually created a Bash allow-rule, a settings entry that permits matching shell commands. That share was growing by roughly 5 percentage points every 5 weeks. The rules were mostly very broad. Anthropic found that 5% of users allowed any shell command outright, and another 43% had interpreter rules like these:

```
Bash(python:*)
Bash(node:*)
```

Anthropic described such interpreter rules as essentially equivalent in practice to allowing any shell command.